**Q: How is a Claude Managed Agents workflow run structured? I need a mental model before reading event logs.**

Think of three nested layers. The outermost is the workflow run itself: one execution of a workflow, the program that the agent wrote. The server executes it in the background. The middle layer is phases. A workflow can divide its work into these named stages, for example "Read the contracts," and phase events show how far the run has progressed. The innermost layer is agent threads. Within a phase the program runs agents, and each agent works in its own session thread on a prompt the program wrote. You don't create those threads, because the server creates them as the workflow needs them. Workflow runs are in beta under the header `managed-agents-2026-04-01`.